**Fixing a typo in an old message**

A developer notices a typo in a user message from several turns back and corrects it before the next call to Claude Fable 5.2, a model with preserved thinking. Claude had already produced thinking after that message, so the edited request no longer matches what that thinking was about. Rewriting `system` or `tools` at that point has the same effect, as does removing or relocating a thinking block that has other thinking blocks on both sides. Each of these makes the request fail the Claude API's prefix check.